Priya maintains the build tooling for a small mobile games studio. Over several months she has added skill after skill to her Claude Code setup, and she has lost track of which ones she still relies on. She wants to clear out the dead weight, but she has no record of what is actually being used or how much space each one takes.

Claude Code has a command for this:

```
/skill-doctor
```

Running it lists the loaded skills that go unused, and it shows what each skill costs in context, meaning the room it occupies in the conversation. With both pieces of information in one place, Priya can see which skills sit idle and how much each one costs her, then prune the ones she doesn't need.